A bookkeeper with twenty years in small-business accounts has been wondering whether the packaged know-how people write for AI agents is something only programmers produce. She assumes the popular examples all come from engineers. Andrew Qu, Vercel's Chief of Software, told Anthropic otherwise. Qu built skills.sh, a registry on top of Anthropic's open Skills spec where developers discover and install agent skills. Asked what had surprised him most about what people were building, he answered that "some of the most popular skills are actually written by non-developers," and he added that he thinks it's amazing. His explanation was that skills let people with a background in a specific field contribute, and his example was a marketer with a couple of skills in the skills.sh top 100.